**Q: Am I right that open tasks in a Common Room manager report are a snapshot, while done tasks count what the rep did?**

Yes. In the Common Room plugin's manager-report skill, `tasksMarkedDone` counts the segment tasks a rep completed and `tasksDisqualified` counts the segment tasks a rep disqualified. Those two can be grouped by `rep`, `team`, `segment` or pairs of these.

`tasksOpen` and `tasksAssigned` work differently. They count tasks assigned now, taken from the latest daily snapshot, and they group only by `rep` or `team`. They take a `time.asOf` value, which is how the skill's team snapshot compares open tasks today with open tasks a week ago.